**Keep the last ten turns and summarize the rest?**

That common trimming plan causes trouble with Claude Fable 5.1. Thinking blocks in the retained turns now follow altered content, so they fail the Claude API's prefix check, and the prompt cache is invalid from the edit forward. One client-side fix is to retain no turns at all: the whole history becomes one summary message followed by the new user turn. Nothing can fail because no thinking blocks remain, and Claude Fable 5.1 reasons afresh on the compacted conversation. The recommended route is to let the server trim, through compaction or context editing.